**Files Claude Cowork saves in the board-deck example**

Claude Cowork saves three files locally in Claude Academy's board-deck example. The first, `q3-board-deck.pptx`, is a 14-slide PowerPoint presentation with narrative structure, speaker notes and anticipated board questions. The second, `q3-data-appendix.xlsx`, is a supporting Excel data appendix with six tabs. The third, `q3-executive-brief.docx`, is a two-page Word pre-read for executives that frames the consolidation bet and what the churn data shows.